**Why a download link does nothing in an MCP App**

A developer adds an `<a download>` link to an MCP App, opens the app in Claude, clicks, and no file arrives. Switching to a `blob:` URL or a `data:` URL gives the same outcome. The cause is the sandboxed frame in which Claude runs the UI of an MCP App (the interactive interface of an MCP server): none of those three methods starts a download there. The fix is to hand each export to the MCP Apps SDK method `app.downloadFile`, which requires version 1.1.2 or later of the `@modelcontextprotocol/ext-apps` package.